Opus offers the widest choice, with six versions, for applications that request their own conversation summaries on either Google Cloud offering or on Microsoft Foundry (hosted on Anthropic). Sonnet follows with four, Fable and Mythos contribute three each, and Haiku has a single entry, Claude Haiku 5.5. Together these make up the 17 models listed there for on-demand compaction, a Messages API beta. The Google Cloud count is the same for the Anthropic managed and Google managed versions of Claude Models on Google Cloud.